# Troubleshooting: Claude Desktop on 3P ignores a setting on Windows

Claude Desktop on third-party (3P) reads managed policy on Windows from `HKLM\SOFTWARE\Policies\Claude` (machine) or `HKCU\SOFTWARE\Policies\Claude` (user). Its local configuration is in `%LOCALAPPDATA%\Claude-3p\configLibrary\`. Match your symptom to one of these causes.

**A value under `HKCU` has no effect.** Look for machine policy under `HKLM\SOFTWARE\Policies\Claude`. The app doesn't merge the two hives. Once machine policy is present, it disregards everything in `HKCU\SOFTWARE\Policies\Claude`, including keys that the machine policy doesn't set. Move the value into the machine hive.

**Locally saved values don't apply.** Check which keys the registry policy sets. If it sets any key other than the group called app-behavior keys, the managed configuration wins and local values are ignored. If it sets only app-behavior keys, the configuration remains local and the user can edit it. In that case, a value that still won't change may be one of the keys that Claude Desktop takes from the managed source alone.

**A JSON config file copied into `configLibrary` isn't picked up.** The app doesn't read an exported **JSON config** file from that directory. Open **Developer → Configure Third-Party Inference…** and load the file with **Import configuration…**.

**A key from your standard Claude Desktop policy does nothing.** Standard Claude Desktop and Claude Desktop on 3P read the same managed-configuration sources, so the policy is in the right place. The 3P app skips keys that are scoped to standard deployments, and `forceLoginOrgUUID` is the one exception.

After any fix, fully quit and reopen the app, because configuration takes effect at launch.